Using disclosed documents in England and Wales for another matter, another claim or a commercial purpose, without permission, is a contempt, according to guidance in Anthropic's anthropics/claude-for-legal repository. The reason given is the implied undertaking (CPR 31.22): material obtained through disclosure may serve only the proceedings in which it was disclosed, unless the court permits otherwise, the disclosing party consents, or the document has been read in open court. That account appears in the chronology skill of the litigation-legal plugin, which builds litigation timelines from documents.